**Q: Which Claude apps gateway policy settings does the server itself enforce? Could someone with a modified client use a model I haven't allowed?**

A patched client can't get around `availableModels`. In a Claude apps gateway policy, that model allowlist is enforced by the Claude Code CLI and is also checked by the gateway at `/v1/messages`. Add `enforceAvailableModels: true` so that the Default model option resolves inside the list:

```yaml
managed:
  policies:
    - match: {}
      cli:
        availableModels: [claude-opus-4-8, claude-sonnet-4-6, claude-haiku-4-5]
        enforceAvailableModels: true
```

`deniedModels` and `availableModelsMatch` also have a gateway-side check, from Claude Code v2.1.299 on the gateway server. By contrast, `permissions` rules, `allowManagedPermissionRulesOnly`, `env`, `hooks`, and `managedMcpServers` are enforced by the CLI only.